Whenever a saved conversation ID stops resolving, a nightly job at a bakery chain writes "expired" into its database. One morning that label lands on an ID that belongs to a different parent organization and was pasted in by mistake.

The job calls `GET /v1/compliance/apps/sessions/local/{session_id}`, the Claude Enterprise Compliance API lookup for a local session, meaning a conversation run on a user's machine. One 404 Not Found answers four situations, and the response does not say which applies:

* Every call in the session has aged past retention.
* Zero data retention is in effect for the session.
* No such session exists.
* The session is in an organization the key cannot read, including one under another parent organization.

"Expired" is therefore a guess. The job should record a neutral state such as "not retrievable". A malformed ID is distinguishable, since it returns 400 Bad Request.